**How Claude can open files and launch scripts inside a Skill**

While using an Agent Skill, Claude can follow a path such as `reference/guide.md`, read the file it finds there, and start a bundled script with a bash command. The Skill's directory behaves as a filesystem that Claude moves through by path. All of this works because Skills run somewhere that supplies filesystem access, bash and code execution together, namely the code execution environment.